**`github_access_changes`: removed repositories shown by ID alone**

`github_access_changes`, a field of Claude Tag's `ccr_agent_proxy_profile_updated` Activity Feed event, sometimes gives a repository removed from a Bundle only its GitHub ID. There are two such cases. In one, the change was made with the API and the organization stores data outside the US. In the other, the organization uses a customer-managed encryption key, might use one, or couldn't be checked for one. The Claude Tag API is in beta for Claude Enterprise organizations only.